A new hire at a solar-installation company is asked to help run the quote-drafting agents on the company's own server. Colleagues can open the pages about self-hosted Claude Managed Agents; the new hire only sees a notice about requesting access.

Self-hosted Claude Managed Agents requires access, and there are two routes depending on where the organization stands. If the Claude Console organization already has it, as the colleagues' experience suggests here, no new request is needed: sign in to the Claude Console at https://platform.claude.com, switch to that organization, and reload the page. If the organization doesn't have access yet, the request goes through the company's Anthropic account team. For the new hire, the first thing to check is which organization is currently selected in the Console.